**What does "ecological fallacy" mean in the data plugin's stats guidance?**

It is the mistake of assuming that a trend seen in aggregate data also applies to the individuals inside those aggregates. The statistical-analysis skill in Anthropic's data plugin, part of the GitHub repository anthropics/knowledge-work-plugins, lists it among the reasons to be cautious about statistical claims. Its illustration uses countries and people: "Countries with higher X have higher Y" does not mean "individuals with higher X have higher Y". The first statement describes a pattern across whole countries. The second describes a pattern across single people, and the first does not establish it.